`tox.ini`, `noxfile.py`, `.python-version`, a `Dockerfile` and CI config can each hold a Python 3.9 floor outside the dependency manifests. Such a floor conflicts with `anthropic` Python SDK 1.x, whose minimum is Python 3.10. These five strings are searched for in those files and in the manifests:

```
requires-python
python_requires
python-version
py39
3.9
```

Raising the floor is the project owner's decision and is proposed as its own change.